**Q: If I say nothing about where a Claude API dream should write, it writes to a new memory store rather than updating an existing one, yes?**

Yes. In the beta Dreams API, `output_behavior` sets which memory store a dream writes its result to, and it defaults to `create_new` when left out of a create request. The other option is `update_existing`.

The type is `BetaOutputBehavior`, which is either `BetaOutputBehaviorCreateNew` or `BetaOutputBehaviorUpdateExisting`. A dream is an asynchronous job that uses past sessions to produce a reorganized version of a memory store. A create request that sets `update_existing` gets status 409 if another dream writing into the same memory store hasn't fully stopped.